**The memory tool's tool-use loop**

The Claude API memory tool runs on the standard tool-use loop. Claude's reply ends in a `tool_use` block that asks for a memory operation, such as viewing `/memories`. Your application performs it, puts the outcome in a `tool_result` block, and sends the conversation back so that Claude can carry on. If you write the handler yourself, branch on the `command` field inside the block's `input`:

```json
{
  "type": "tool_use",
  "id": "toolu_01C4D5E6F7G8H9I0J1K2L3M4",
  "name": "memory",
  "input": {
    "command": "view",
    "path": "/memories"
  }
}
```